While testing a log-analysis assistant, a developer sees one shell command run immediately, a second get refused and a third wait for approval. All three used the same tool with the same configuration, and it looks like a bug.

With the `auto` permission policy (`{"type": "auto"}`) in Claude Managed Agents, this is expected. The server judges individual calls rather than tools. Its evaluation takes in the call's input and the session's content up to that point, so two `bash` calls can receive different treatment.

Every call ends in exactly one of three outcomes: it runs, it is denied, or it pauses for approval. The application should be ready for all three, including answering pauses with a `user.tool_confirmation` event. If the developer wants every `bash` call to wait for a person, that tool should be set to `always_ask` instead.